At a regional airline, maintenance planners search internal reports by typing things like "what did ops say about WO-5582?" Kenji built the search tool with hybrid retrieval, meaning vector search and BM25 search run together with their results merged. It works well overall, yet these shorthand questions keep producing a list in the wrong order.

This is a known rough edge: hybrid retrieval can return imperfectly ordered results when a query uses specific terms or abbreviations. The Claude Academy course "Claude with Amazon Bedrock" addresses it with LLM-based re-ranking. After the merge, Kenji passes the results and the planner's question to Claude and asks for the most relevant documents in order of decreasing relevance. Claude draws on context to reorder them. Kenji should expect slower searches, since each one now waits for Claude's reply.